Messages are going out, but nothing appears on screen: a freelance web developer needs the agent's replies to show up in the browser. The Research Desk workshop, Anthropic's sample in anthropics/cwc-workshops, teaches that a Claude Managed Agents session is read by streaming its events. The conversation is an event log, so reading it means following that log. The exercise is TODO(workshop-2), a stub in `src/app/api/desk/stream/route.ts`. There he opens the stream with this call, whose exact shape the stub's comment spells out:

```ts
client.beta.sessions.events.stream(...)
```

He then forwards each event to the browser as an SSE frame. With this stub and the one that sends messages filled in, he restarts `npm run dev`, opens the Desk tab and says hello, and the reply streams in.